A hotel-reservation site written in PHP never used beta features when looking up Claude models, so its developer expected the upgrade to Claude API version `2026-10-21` to leave those calls alone. The calls pass their arguments by position, though, including a workspace ID and request options.

In the PHP SDK for this API version, `$client->models->retrieve()` and `$client->models->list()` no longer take `betas`. With that parameter gone, `workspaceID` and `requestOptions` each move up one place in both methods. A positional call written for the old order puts its values in the wrong slots, so drop whatever filled the `betas` position and recheck the rest.

Passing `betas` by name throws `Error: Unknown named parameter $betas`. If the site later needs a beta header, it uses the beta namespace:

```php
$page = $client->beta->models->list(betas: [$beta]);
```